The layout choice in Claude, meaning the beta new look or the old look, is saved to the user's account together with the sidebar setup. Switching back to the old look therefore switches other devices too, including an iPhone or iPad. Returning works per browser: click your initials or name in the lower left corner and select "Try the new look" in each browser where you switched back.